Choosing formally between competing designs means deciding which criteria count, weighting each by importance, scoring every option on each criterion, ranking the options by weighted total, and writing a memo that can defend the chosen one when it is reviewed. Engineering teams call this process a trade study. That is how Claude for Manufacturing's trade-study-report skill defines the term, and the skill is named after the report it writes.